The Anthropic C# SDK is Anthropic's client library for calling the Claude API from applications written in C#. It targets .NET applications and provides convenient access to the API through a client class named `AnthropicClient`. The library also includes `IChatClient` integration. Claude features such as tools and structured outputs are explained in the platform's feature guides, and the C# API Reference lists every API method and parameter.